**Four misconceptions about tool permissions in Claude Managed Agents**

The `auto` permission policy has the server evaluate each tool call and run it, deny it or pause it for approval. These beliefs about it and about approvals are wrong.

**"A fetched page cannot sway the evaluation, because it is not my instruction."** The premise is right and the conclusion is not. A fetched webpage does not count as the developer's intent, and neither does a tool result, an MCP server's response or a message between session threads. The server can read all of these, however, and their text can influence a decision, even toward allowing a call.

**"My client has the last word on every call."** The client answers only calls that ask. Each tool-use event reports the permission check's outcome in `evaluated_permission` (absent on some `agent.custom_tool_use` events). A `user.tool_confirmation` for an event where that outcome is not `"ask"` gets a 400. Calls that the server denied under `auto` are in that group and stay denied.

**"A pending approval always idles the whole session."** With async tools it does not. The call that asks for confirmation waits on its own, and the `session.status_idle` event might never be emitted.

**"A type error on `auto` means the API rejects it."** In Python, TypeScript and Ruby the policy is an untyped dict, object literal or hash:

```python
permission_policy = {"type": "auto"}
```

The Python and TypeScript SDKs type-check this value only from the release that adds it. On an earlier release the type checker may object, yet the wire API accepts the value regardless.